# Porting a browser driver from Python to TypeScript

Anthropic's Python and TypeScript SDKs both include the browser toolset class in beta. A driver, the code that operates the browser for Claude's browser use tool, is a subclass of `BetaAbstractBrowserToolset20260801` in either language. When a team moves a driver between the two, these spellings change:

| Concept | Python | TypeScript |
| --- | --- | --- |
| Module with the input types | `anthropic.types.beta` | `@anthropic-ai/sdk/resources/beta` |
| State report method | `_browser_state` | `browserState` |
| Blocked navigation | `anthropic.tools.browser.BetaNavigationRefused()` | `{ type: "navigation_refused" }` |
| Dismissed native dialog | `anthropic.tools.browser.BetaDialogDismissed(kind=..., message=...)` | `{ type: "dialog_dismissed", kind, message }` |
| Early start options | `stream=True`, `run_tools_eagerly=True` | `stream: true`, `runToolsEagerly: true` |

**Inputs.** A member is one browser action, such as `navigate`. In both languages it is handed the call context together with a typed input object, for example `BetaBrowserNavigateInput`.

**State entries.** Python uses classes for blocked navigations and dismissed dialogs, and TypeScript uses plain objects. Either way, they belong in the report's `state_changes`.

**Two TypeScript-only rules.** Rename the `type` member to `type_`. Declare every member as a method: the SDK looks members up on the prototype, so arrow-function fields are the wrong form.

**The runner loop.** The tool runner normally waits for Claude's response to end before running that turn's calls. The early start options let it begin a browser or computer call mid-stream. With streaming on, each iteration over the runner hands you a stream rather than a message, so port the loop body accordingly. The risk carries over unchanged: once a call has begun it can't be undone. If the response is truncated at `max_tokens`, or your loop exits early, the action happens and Claude never sees its result.